**Which copy of the config do I edit when preparing an upgrade?**

*First time upgrading our self-hosted Claude Managed Agents install. We have a few nonstandard pieces, so I know extra steps are involved. My plan was to edit the live deployment's files and then copy them over. Is that right?*

Change that plan. Some setups of self-hosted Claude Managed Agents need extra work at upgrade time, and two default rules cover that work. Settings are changed only in the new release's files, so the files of the release you are replacing stay as they are. The work itself is done while the old release is still running.

Both rules are defaults. When the instructions for a particular special case give a different timing or tell you to edit other files, follow that case's instructions instead.